The `initial_events` array of a Claude Managed Agents session, which holds events sent as part of creating the session, accepts exactly two event types: `user.message` and `user.define_outcome`. It can contain at most 50 events. A scheduled deployment has a field of the same name with different rules: the deployment's version takes `system.message`, while the session's version does not accept that type.